**Q: Zoom Video SDK web error types: what do `INVALID_OPERATION`, `INTERNAL_ERROR`, `OPERATION_TIMEOUT` and `INSUFFICIENT_PRIVILEGES` mean?**

The error reference in the Zoom plugin for Claude gives each type a meaning and a common cause:

| Error type | Meaning | Common cause |
|---|---|---|
| `INVALID_OPERATION` | Duplicated operation | Calling the same method twice |
| `INTERNAL_ERROR` | Service unavailable | Network issues |
| `OPERATION_TIMEOUT` | Timed out | Slow connection |
| `INSUFFICIENT_PRIVILEGES` | Host or manager rights needed | Not authorized |

Two of the four point toward connectivity: `INTERNAL_ERROR` and `OPERATION_TIMEOUT`. With `INVALID_OPERATION`, look for a repeated call in your code. The plugin's troubleshooting guide also checks for `INSUFFICIENT_PRIVILEGES` in another situation, when `startVideo()` fails because the browser's camera permission was denied.